"Why does my stream reader say the search found nothing?" asks an engineer building a real-estate neighborhood guide. His hand-written parser opens an empty buffer for each block, appends every delta event, and reads the buffer when the block closes. Text comes through fine, yet the search findings vanish.

His parser throws away the opening event's payload, and that is where the data sits. In Anthropic's example of a streamed Messages API request with the web search tool on `claude-opus-5-6`, the `web_search_tool_result` block delivers its results array inside `content_block_start`. The next event is `content_block_stop`, with no `content_block_delta` between them (the first payload is shortened here):

```sse
event: content_block_start
data: {"type":"content_block_start","index":2,"content_block":{"type":"web_search_tool_result","tool_use_id":"srvtoolu_014hJH82Qum7Td6UV8gDXThB","content":[...]}}

event: content_block_stop
data: {"type":"content_block_stop","index":2}
```

The fix is to read `content_block.content` as soon as a block of that type starts.